Kofi's preview refuses to start. Another process holds port 3000, his `yarn` script has that port written into it, and his `runtimeArgs` doesn't pass a port.

In the Claude Desktop Code tab (v2.37337.0 or later), this combination leaves the server stopped when `autoPort`, the port conflict field in `.claude/launch.json`, is unset. There are three fixes for this case: free the port, remove the hardcoded value from the script, or change `port` in `.claude/launch.json` to match the script.

Adding `"autoPort": true` looks like a shortcut, but it works only for a script that reads `PORT`, the environment variable that carries the assigned port. Kofi deletes the fixed port from his script and has the server read `PORT`.